The pigeonhole exit is an early-stopping rule in the math-olympiad skill from Anthropic's claude-plugins-official repository. Proofs in that skill are judged by a verifier vote that needs 4 to confirm and 2 to refute, and the pigeonhole exit stops launching further verifiers as soon as the outcome of that vote is decided. The skill says this saves about 30% of verification cost on clear cases.